Files named output_prefix-000.jpg, output_prefix-001.jpg and onward are what results when every image is pulled out of input.pdf with the command below. The last argument sets the prefix, and numbering begins at 000. The program is pdfimages, part of poppler-utils, and it is what Anthropic's pdf skill (anthropics/skills) uses for image extraction.

```bash
# Using pdfimages (poppler-utils)
pdfimages -j input.pdf output_prefix
```